`customer-interviews` belongs to the Kowalah plugin, which the Claude marketplace lists for marketing team leaders. The skill helps run, improve or set up a standing programme of customer interviews organised by persona. Those interviews cover four topics: why people buy, why they expand, why they renew and why they leave.